**One-turn hint or lasting instruction?**

*I'd assumed a `system.message` in Claude Managed Agents was a per-turn note, the kind that affects the next reply and then stops mattering. I wanted to use it for a single throwaway nudge. Right mental model?*

That model is wrong. A `system.message` event carries privileged system-level context, and its reach is the turn it accompanies plus every later turn of the session. If you send "Answer in French" on the third turn, that content still applies on the tenth. Reserve the event for context that should shape behavior going forward, such as a persona, a revised constraint or a detail fetched at runtime. It works only when the agent's primary model supports it, which Claude Sonnet 5 does not.